A recipe app turns a cook's typed notes into structured ingredient lists. Some of its requests constrain the reply's format and others force a tool call. At startup the developer clones one of these requests, sets output length to zero to get the long instructions cached, and receives an error.

The cloned call is a Claude API cache pre-warm (`max_tokens: 0`), which writes the prompt cache without producing a reply. It cannot include `output_config.format`, and it cannot include a `tool_choice` of `{"type":"tool"}` or `{"type":"any"}`. Each one causes an `invalid_request_error`.

Strip those from the pre-warm, and put `cache_control` on the last block shared with real requests, either the system prompt or the tool definitions. Only the `format` part of `output_config` is rejected. An effort value such as `output_config={"effort": "high"}` in Python should stay when real traffic sends it.